Long refactoring sessions in Kenji's internal coding tool get condensed from time to time. He wants a log line for each occasion that says whether it was requested by hand or happened automatically, and with which instructions.

The `PreCompact` hook event of the Python Agent SDK (`claude-agent-sdk`) fits this. A hook is an async callback registered through `ClaudeAgentOptions`, and for this event it receives a `PreCompactHookInput`. Besides `hook_event_name` (always `"PreCompact"`) and the base fields such as `session_id`, the input has `trigger`, which says what triggered the compaction and is either `"manual"` or `"auto"`. It also has `custom_instructions`, the custom instructions for compaction, typed `str | None`, so Kenji's code must handle `None`.

```python
from typing import Any
from claude_agent_sdk import ClaudeAgentOptions, HookMatcher, HookContext


async def log_compaction(
    input_data: dict[str, Any], tool_use_id: str | None, context: HookContext
) -> dict[str, Any]:
    print(input_data["trigger"], input_data["custom_instructions"] or "none")
    return {}


options = ClaudeAgentOptions(
    hooks={"PreCompact": [HookMatcher(hooks=[log_compaction])]}
)
```